**What does the `0_33` mean in the Anthropic Rust crate's OpenTelemetry feature?**

*I saw `opentelemetry-0_33` in a teammate's setup notes, and I don't know whether the number matters.*

It matters: the number is the OpenTelemetry version that your crates have to match. To set up tracing with the Anthropic Rust SDK, add the crate with that feature enabled:

```bash
cargo add anthropic --features opentelemetry-0_33
```

If your application doesn't use the OpenTelemetry SDK yet, install it with a console exporter, which prints spans:

```bash
cargo add opentelemetry@0.33 opentelemetry_sdk@0.33 opentelemetry-stdout@0.33
```

All three crates carry `@0.33` because the feature's name is `opentelemetry-0_33`, and the version has to be the same as the one in that name.